**Setting up a code intelligence plugin**

A Claude Code code intelligence plugin, which connects Claude Code to a language server for one language, is set up in three steps, in this order:

1. Install the language server binary on your machine.
2. Install the plugin from Anthropic's official plugin marketplace.
3. Confirm that the server starts.

The binary comes first and the plugin second. The finished setup works in terminal sessions, not in cloud sessions.